A mechanic's assistant for an auto repair chain keeps one Claude conversation open per vehicle, with a long service manual cached at the start. Halfway through a job, the app swaps the shape of Claude's answer: a diagnosis object at first, a parts order later. The developer notices that the cached manual stops being reused right after each swap.

The swap is the cause. The app uses JSON outputs, the part of structured outputs on the Claude API that makes a response follow the schema sent in `output_config.format`. Any change to `output_config.format` invalidates the prompt cache for that conversation thread.

To keep the cache, the developer defines one schema that holds both the diagnosis fields and the parts fields, then sends it unchanged on every turn. If two separate schemas are worth having, each switch should be planned as a cache reset.